**Keeping everyday work on Sonnet and Haiku**

An owner of a customer-support outsourcer's Claude organization keeps posting reminders asking agents to pick lighter models for routine replies. Few people remember to do it.

Efficient mode for the new unified Claude experience replaces the reminders with a setting. The unified experience, available on Enterprise plans as Chat and Cowork unified, combines chat and Cowork. With Efficient mode on, members can use only Sonnet and Haiku models in it, and new sessions start on Claude Sonnet 5.5 at low effort.

Other products aren't affected, so the setting won't restrict the company's Claude Code users. The starting point may also change: as lower-cost models become available, Anthropic may update the default model and effort level to keep the best balance of performance and cost. Owners turn the mode on from the Models page for the whole organization.